A related key, in Claude Desktop 18.19841.0 or later, is one that the app takes from the managed profile alone because the profile sets another app-behavior key. If the profile doesn't set the related key, it takes its default, so an administrator who wants a different value sets it in the profile. Adding it brings in that key's own related keys in the same way. A key set with an empty value, or with a value that Claude Desktop can't read, still makes the app ignore other sources for that key and its related keys.